**Q: I'm honestly bad with money jargon. If I use Personal Finance in Claude, do I need to know the right terms to get anything useful out of it?**

No. Personal Finance in Claude, which Anthropic announced in beta on November 5, 2026, lets you connect your bank and card accounts and then ask about your money in your own words. Claude bases its answers on your balances and transactions and gives them in everyday language. If a term comes up that is new to you, Claude can explain it. So you can phrase a question the way you normally talk, and ask what a word means when you meet one you don't recognize.